The confirmation box says nothing about losing a note, so a developer at a greenhouse-sensor company takes it as a sign that removing a blocked security sign-off is harmless.

Silence in that box is not reassurance. When the Security posture page in claude.ai has refused a save because the attestation has a comment that the organization cannot see, **Clear attestation** does end the refusal. It also deletes the hidden comment, which cannot be undone, and ends the attestation if it is still in effect. The confirmation normally leaves the comment unmentioned. The exception is an Accepted risk or Failed attestation on an automatic control with a note that it is not in effect because the control's check passes; there the confirmation warns of the deletion. The developer should cancel and contact the Anthropic account team before clearing.